**Session runtime follows session status**

Session runtime accrues whenever a Claude Managed Agents (beta) session is `running`. With async tools, which let the agent work while tool calls run from its scripts, `running` includes stretches in which the agent does nothing but wait for a script or for a call that the server runs. A call that waits on your client is treated differently: it accrues no runtime once nothing else runs and the session is idle.